`/legal-clinic:build-guide`, in the legal-clinic plugin of Anthropic's claude-for-legal repository, offers the supervising attorney a test run once the practice-area guide is written. The offer is to run `/legal-clinic:draft` on a sample client letter under the configured pedagogy posture (`assist`, `guide` or `teach`). If the supervisor says yes, the skill directs Claude to simulate the drafting skill reading the new guide and to walk through one full cycle, which shows the supervisor what a student would see.